Adaptive mode is what the Claude API applies on Claude Opus 5 and later and Claude Sonnet 5 and later when a request contains no `thinking` parameter at all. On those models, leaving the field out gives the same mode as writing `thinking: {type: "adaptive"}`. The TypeScript request below to Claude Opus 5.6 therefore runs with adaptive thinking.

```typescript
import Anthropic from "@anthropic-ai/sdk";

const client = new Anthropic();

const stream = client.messages.stream({
  model: "claude-opus-5-6",
  max_tokens: 64000,
  messages: [{ role: "user", content: "Plan a three-day hiking route" }],
});
```